# Decision Guide: Does This Account Go Into the Household?

Anthropic's Claude for Financial Advisors plugin includes rules for systems that store accounts and owners but have no household record, custodians among them. The rules revolve around the confirmed set, meaning the accounts the advisor has said belong to the household. Claude is told to take that set as given. Each case below shows the instruction that applies.

**The owner's name matches, but the advisor did not confirm the account.** It is not added. A matching name is never grounds for adding an account.

**The advisor confirmed it, but the title looks different.** It is not dropped. Joint accounts, trust accounts and accounts under a maiden name can all be the household's without a name match, which is why the advisor decides membership and a system read cannot.

**The advisor named a single account.** The scope stays at that account and is never widened to its household.

**The advisor confirmed a household's accounts.** The household is never narrowed to one account.

**The system puts the account in the same household group as a confirmed one.** Some systems make such groupings of their own. The account can go on the list as a candidate, labeled with the grouping, which counts as a hint. The advisor still gives the answer.

**The search found an unconfirmed account tied to the household**, for instance one where a member holds a power of attorney. Claude is to raise it in its reply, state the person's role and ask whether it belongs in this review. A yes from the advisor brings it into the confirmed set.